A QA tester is drafting awkward cases for a swap-repricing run. Two worry her: incoming legs whose token amounts add up to nothing, and shares that round to the cent and leave a penny unaccounted for.

The repricing logic of `tres-asc845-swap-reprice-skill`, in the TRES Finance plugin for Claude Code, covers both. Normally it spreads the difference between total outflow fiat and total inflow fiat across the inflows, the assets received, in proportion to their token amounts. If `totalInflowTokens == 0`, there is no proportion to use, and the difference is distributed equally across the inflows instead.

For rounding, the last inflow in the group receives the remainder. That leg absorbs whatever rounding the other shares produced, which ensures the inflows match the outflows exactly and the clearing account nets to zero.